**Could someone give me a checklist for moving our Go, Java and Python services off the Files API beta?**

Migrating off `files-api-2025-04-14` takes three steps.

1. Drop `anthropic-beta: files-api-2025-04-14` and switch namespaces. Python calls `client.files` instead of `client.beta.files`. C# and Go use `client.Files`, Java and Rust use `client.files()`, and PHP uses `$client->files`.
2. Replace `after_id`/`before_id` loops with the `page`/`next_page` cursor or the SDK auto-pagination helpers.
3. Read `expires_at`, which appears only without the header; `null` means no expiration.

Staying on the beta namespace works only with SDK releases that no longer send the header, starting at Python 1.2.0, Go 1.68.0 and Java 2.59.0. Earlier releases send it from that namespace even when you pass no beta names.